Covering for a colleague on leave, an employment lawyer needs to find the strategy notes, the letter itself and the follow-up dates for a demand sent to a departing employee. The `litigation-legal` plugin in Anthropic's claude-for-legal repository gives each demand letter its own folder, named by a short identifier called a slug:

```
demand-letters/
└── [slug]/
    ├── intake.md
    ├── draft-v1.docx
    └── checklist.md
```

`intake.md` holds context gathering, strategy, leverage and privilege filters. `draft-v1.docx` is the letter, with v2 and v3 added as it is iterated. `checklist.md` is the post-send checklist, covering delivery, copies, calendared deadlines and follow-up. For the strategy she opens `intake.md`, for the wording the `.docx` drafts, and for the dates `checklist.md`.